**A record that disappeared from Claude Academy results**

When an enrollment seen earlier in the Admin API no longer comes back, the member may have removed it through their own action. A member who deletes their Claude account loses their Claude Academy enrollments with it, and so does one who deletes only their Claude Academy data. In both cases the enrollments are deleted, which leaves nothing for `GET /v1/organizations/academy/enrollments` to list for them.